Everyone on a documentation team pastes the house style guide into the chat before asking for an edit, and half of them paste an old copy. The site maintainer wants the server's copy to arrive together with the editing template. In the Model Context Protocol (MCP), version 2026-07-28, that is an embedded resource inside a prompt message.

Embedded resources bring server-managed content, such as documentation, code samples or other reference materials, directly into the conversation:

```json
{
  "type": "resource",
  "resource": {
    "uri": "resource://example",
    "mimeType": "text/plain",
    "text": "Resource content"
  }
}
```

The `type` is `resource`, and the nested object carries the content along with its URI and MIME type. The alternative, a resource link of type `resource_link`, gives only a URI that the client can fetch. Because the maintainer wants the guide's wording present in the message itself, embedding is the option that fits.